**Claude Desktop: starting with one folder**

Claude Desktop lets a user grant Claude access to a single folder instead of the full desktop. For a file-organizing task, a user who is nervous can begin with only the Downloads folder or only the Documents folder. Claude reaches just the folders that have been connected. Once the user has seen how the organizing works, they can expand access to more of the computer's files.